**What's the difference between `environment_not_found` and `environment_archived` in the Claude Tag API?**

Both point at `settings.environment_id`, but their status and fix differ.

`environment_not_found` has status `404`. The setting names no environment or runner pool that your organization can use for that channel or workspace. Despite the `404`, the thing to correct is that setting, not the ID in the request path.

`environment_archived` has status `400`. The setting names an archived environment, so name an active one.

Both codes arrive in `error.details.error_code`. The Claude Tag API is a beta for Claude Enterprise organizations only.